Contribution metrics (public beta) for Claude Code compare shipping activity on GitHub with and without Claude Code. They are for Team and Enterprise organizations on GitHub Cloud, and not for Console users or organizations with zero data retention (ZDR) enabled for Claude Code. Setup takes six steps:

1. Install the Claude GitHub App (github.com/apps/claude) on the organization's GitHub account.
2. Log in as an Owner or Primary Owner.
3. Open Organization settings > Claude Code (claude.ai/admin-settings/claude-code).
4. Enable the Claude Code analytics feature if it isn't on yet.
5. Toggle on **GitHub analytics**.
6. Select the GitHub organization(s) to include in the comparison.